One thinking title per text-bearing event in a Claude API stream comes from `display: "titles"`. Text confined to progress update blocks, with empty strings in reasoning blocks, comes from `"updates"`. Summary text points to `"summarized"`, and some models send it only when the reasoning has ended. An empty string in one or more events is what `"omitted"` produces. In every case, the event that carries this payload is `thinking_delta`.